A batch job that drafts full screenplay treatments has no live audience, so its author makes one plain call and waits for the result. After she raises `max_tokens` to leave room for reasoning and a long draft, the Claude SDK refuses the call. The SDK can refuse a request that could run longer than 10 minutes without streaming, and a large `max_tokens` value can set off that check. The threshold is given separately for each SDK. Shrinking the limit again isn't necessary. She should stream the request and collect the final message with the SDK's helper. The job doesn't need to display anything as it arrives, and the code that saves the treatment can work from the final message that the helper returns.